**Q: Am I right that the Lumin plugin only lets Claude send an existing document for signature, and I still have to write the contract myself?**

No, drafting is part of it. With the Lumin plugin connected, Claude can draft contracts, and it can also generate documents from your own Lumin templates. When the document is ready to go out, Claude can send a signature request that carries both a signing order, meaning the sequence in which people sign, and a due date. For example, you could ask Claude to draft a services contract and then send it so that your client signs first and your director signs second, with a date by which it is due.